Attaching a resource to an agent session leaves a record in the compliance activities that the Claude API lists at `GET /v1/compliance/activities`. The record answers both which resource and which session: the attached resource appears as `resource_id`, with a value like "resource_01HX...", and the receiving session appears as `session_id`, with a value like "session_01HX...". Neither string is optional. The activity type for this event is `platform_agent_session_resource_added`.